A customer support assistant built on Claude needs to feel responsive, and its developer is about to create the AWS key that will encrypt the team's Claude data. Her question is which region to pick. For customer-managed encryption keys (CMEK) with AWS KMS, the key can be created in any AWS commercial region, and `us-east-2` gives the lowest latency, which makes it the choice for her goal.

In the AWS KMS console, she switches to that region before clicking **Create key**. With the AWS CLI, she saves the key policy as `key-policy.json` and passes the region as an option:

```bash
aws kms create-key \
  --region us-east-2 \
  --description "Anthropic CMEK" \
  --key-usage ENCRYPT_DECRYPT \
  --policy file://key-policy.json
```